The aia-generation skill (ai-governance-legal plugin, anthropics/claude-for-legal) tells Claude to generate a one-page brief when a non-lawyer has not had an attorney review an AI impact assessment before certifying it. The brief covers the system, the regulatory classification, the risks identified, the mitigations in place, residual risk, open questions and what to ask the attorney. Users who need a lawyer are pointed to their professional regulator's referral service: the state bar in the US, SRA/Bar Standards Board in England & Wales, or the Law Society in Scotland, NI, Ireland, Canada and Australia.